**I keep reopening the Claude Code debug log after each action to see what my mod did, and it's full of unrelated lines. Is there a way to just watch my mod's entries as they come in?**

Yes. Use two terminals. In the first, start Claude Code with a log path you choose:

```bash
claude --debug-file ./mod-debug.log --plugin-dir ./first-mod
```

In the second, follow that file and filter for your mod's name:

```bash
tail -f ./mod-debug.log | grep first-mod
```

`tail -f` keeps following the file as Claude Code writes to it, and `grep first-mod` shows only the lines that contain the mod's name. Replace `first-mod` and the log path with your own.